**`headers` and `headersHelper` on Claude Code `archive` plugin entries**

`headers` and `headersHelper` are fields that a plugin entry in a Claude Code `marketplace.json` can set when its source is an `archive`. They supply request headers for the download. `headersHelper` is a command that must print a JSON object of string values, exit zero, and finish within 10 seconds; otherwise the download doesn't happen. Git-hosted content works differently: the catalog has no field for a git token, and reaching a git-hosted marketplace or plugin depends on each user's own git setup.